When a machine breaks down, a ranked list of likely causes gives the technician something to check before deciding what to do next. Claude can produce that ranking after reading four kinds of material: sensor exports, repair notes, photos and the manual. The checking and the decision remain with the technician. Diagnosing a breakdown in this way is one of the processes that the skills in Anthropic's Claude for Manufacturing plugin can run.